Whether a change to an agent system holds is answered by setting two eval runs against each other on task completion, latency, model calls, tokens and cost, with a list of tasks whose writes or routes changed. Predicting the next run's token use takes one measured run. Two commands do these jobs:

```text
scripts/compare.py <flow dir> <before> <after>
scripts/estimate.py <flow dir> <measured variant> --reps N
```

Adding `--actual <variant>` to the second places the estimate beside a finished run's real use. Both take the flow dir, holding a subfolder per variant, which is `.claude/hillclimb/<name>/` unless results live elsewhere. They belong to Anthropic's `single-agent-loop` skill in single-agent-loop-kit.